**Turning off local Code sessions in Claude Desktop on 3P**

Besides local Code sessions, Claude Desktop on third-party (3P) offers SSH remote sessions, in which the Claude Code engine edits files and runs commands on a host such as a development server, a build box or a cloud workstation. The remote kind needs version 1.40609.0 or later and stays off until an administrator allows hosts. An administrator who wants to switch off the local kind uses the setting named `disableDesktopLocalSessions`.